**`provider_not_allowed`**

`"provider_not_allowed"` is an `error.type` value on Claude Code's `claude_code.managed_settings_resolved` OpenTelemetry event, seen only when `managed_settings.trigger` is `"refused"`. It means Claude Code stopped the session because the session would use an API provider, or send a provider's traffic to a host, that the managed `allowedProviders` list doesn't allow. This value requires Claude Code v2.1.285 or later, a newer release than the v2.1.274 that the event itself requires.